Inès, a game-tools programmer on Windows, chose her PC's PowerShell script rules deliberately. She wants the commands that Claude Code runs to follow those same rules, but scripts that her own shell would refuse still run from Claude Code.

The cause is that Claude Code passes `-ExecutionPolicy Bypass` by default whenever it spawns PowerShell, so that `.ps1` scripts and module imports work on default-Restricted Windows installs. The fix is the environment variable `CLAUDE_CODE_POWERSHELL_RESPECT_EXECUTION_POLICY`. With a value of `1`, Claude Code stops passing that flag for tool calls, hooks, and status line commands, and the machine's effective execution policy applies instead.

```powershell
$env:CLAUDE_CODE_POWERSHELL_RESPECT_EXECUTION_POLICY = "1"
claude
```

A variable set this way lasts for that terminal session. Group Policy `MachinePolicy` and `UserPolicy` are never overridden by the process-scope bypass, whether or not Inès sets the variable.